**Lost `data/` with a current backup on hand**

Copying files back is only the first part of recovering a Claude Enterprise MCP tunnel whose Docker Compose `data/` directory disappeared entirely. The restored directory needs its original owner and mode. The server certificate inside the backup may have expired, so it gets updated next. Both containers are then created again. This sequence is the backup restore path, and it depends on having a current backup of `data/`; without one, the directory is rebuilt through a different procedure.